**Decision guide: which way to create a Claude design system**

A Claude design system stores a brand's colors, typography, components, and layout patterns for Claude to apply to new designs and decks. The feature is in beta on Pro, Max, Team, and Enterprise plans, and on Enterprise an owner has to turn it on first. The right creation route depends on where the brand currently lives.

**First, confirm that there is source material.** At least one of these is required:

- a codebase with a design system or component library
- a slide deck or document that reflects the visual identity
- brand guideline assets, such as logos, color palettes, and typography specs

A single source is enough to begin, although additional sources give Claude more to work with.

**If the brand is mostly fonts, colors, and guidelines, use a chat.** Ask Claude to build a design system from connected apps, uploaded files, Figma files, decks, logos, and fonts. Brand design systems are the best fit for this route.

**If the design system already exists as React components, use Claude Code.** Run this command:

```
/design-sync
```

It reads the tokens and components directly, and it works best for product design systems in code.

**If the team already built design systems at claude.ai/design, migrate them.** Open the "Design" tab at the bottom of the Claude sidebar and click "Migrate team design systems" in the banner. Every migrated design system becomes an artifact that Claude can use in any chat, including in Claude Code. Some cleanup may be needed afterward, so each one carries a banner with "Let Claude clean it up," which has Claude tidy the guide, tokens, and components.